A restaurant owner who uses Claude for small technical jobs often watches it take one step after another without understanding what any of them are for. She would like a short, ordinary-language explanation beside each step.

One plugin in the Claude marketplace is described as doing this. It is called Gabbiere, and GLP Labs makes it. According to its listing, Gabbiere shows "What the AI is doing, in plain words, under every action." That wording is the listing's own description of the plugin, and it matches her wish on two points: the explanation is in plain words, and it appears under each action.

The tagline is also given in Italian: "Cosa fa l'AI, in parole semplici, sotto ogni azione." To get the plugin, she opens the Gabbiere page at claude.com/marketplace/plugins/gabbiere and uses the "Add to Claude" link, which opens in a new tab.